While tidying up a forked integration, a contractor notices that the signed text includes an ID that seems redundant. The reply destination is already covered, so he wonders whether he can drop the extra value.

He should keep it. In the Linear × Claude Managed Agents bridge quickstart from anthropics/claude-quickstarts, `linear_route_sig` is the HMAC stored in session metadata to prove that a reply route came from the bridge. It covers the Linear session ID and organization ID, and also the Claude session ID, which is included deliberately.

The quickstart's skill.md gives the reason: the people who can forge metadata are the same people who can read it. If the signature covered only the route, one of them could copy it onto a different session, and it would still verify. Signing the Claude session ID ties the signature to one session.